**Porting the region setting of a Claude Bedrock client between languages**

Translating a Claude integration on Amazon Bedrock's `bedrock-runtime` endpoint from one Anthropic SDK to another means renaming the explicit region setting, even when the value stays `us-west-2`. Snake case serves Python and Ruby, camel case serves TypeScript, and Rust uses a builder method. A port from TypeScript to Python changes `awsRegion` to `aws_region`; a port to Rust moves the value into `.region(...)`.

```python
client = AnthropicBedrock(aws_region="us-west-2")
```

```typescript
const client = new AnthropicBedrock({ awsRegion: "us-west-2" });
```

```ruby
client = Anthropic::BedrockClient.new(aws_region: "us-west-2")
```

```rust
let client = bedrock::ClientBuilder::from_env().region("us-west-2").build()?;
```